**Did the idea behind Claude Design work on the first try?**

No. Nate Parrott, the Anthropic product designer who built Claude Design, says the results of his first attempt weren't good. Because Claude Code runs in the terminal, where everything is text, he initially treated the design problem as a text problem too. He copied output into Claude, attached screenshots and asked, "Here's a feature we want to add. Why don't you design it?" After that disappointment he spent a month or so, as a side project, searching for ways to get better design output from Claude.